A request to run SQL in `us-west1` goes out over MCP's Streamable HTTP transport with `Mcp-Method: tools/call`, `Mcp-Name: execute_sql` and `Mcp-Param-Region: us-west1`, while `"region": "us-west1"` also stays among the JSON-RPC arguments. The third header exists because the tool's `inputSchema` declares:

```json
"region": {
  "type": "string",
  "x-mcp-header": "Region"
}
```

This is the Google Cloud Spanner `execute_sql` example from SEP-2243, the Model Context Protocol proposal created 2026-02-04 and finalized; changes made since then are in the current specification.